**Q: How do I tell whether the Claude Code session I'm looking at is a normal one or a background job?**

Run `/status`. Claude Code 2.1.221 (August 4, 2026) changed that command to show the session kind. There are three values to recognize. `interactive` identifies an interactive session. The other two both identify a background job, which `/status` reports as either `attached` or `unattended`. So if you see `attached` or `unattended`, you are dealing with a background job, and if you see `interactive`, you are not. When the session kind is missing from the output, run `claude --version` to check whether your installation predates 2.1.221.